Before launching a fallback model, the engineer behind a moving company's quote assistant wants a review checklist: what can the app's own code get wrong when a chat changes Claude models? Changing `model` by itself never fails the Claude API's prefix check, which verifies that the conversation before a thinking block is unchanged. The bugs come from what the switch sets off, and there are three kinds.

1. **Removing reasoning.** The code strips thinking blocks or rebuilds history from what each model saw. Stop stripping; the API omits unreadable blocks.
2. **Rewriting the setup.** A re-rendered `system` prompt or tool list persists past the switch. Send identical `system` and `tools` to models where one checks the other's blocks.
3. **Sending an unsupported shape.** The target rejects the `thinking` configuration or mid-conversation `role: "system"` messages (Claude Sonnet 5 doesn't accept those messages). Use settings that each model accepts.